A product designer on a contract-drafting tool is writing the label for a control on the payments settings screen, where a customer connects their Claude organization. Her drafts include "Connect Claude billing" and "Link your Claude account". In Claude Platform OAuth (beta), this control is the Linked billing button, and it has exactly one phrase: **Link your Claude organization**.

Her second draft is an easy mistake, because "Link your Claude account" is real wording that belongs to the other button. The Claude sign-in button offers six phrases: "Sign in with Claude", "Sign up with Claude", "Continue with Claude", "Log in with Claude", "Link your Claude account", and "Link your Claude identity". That choice does not extend to Linked billing. The two buttons share a design, but the payments screen should read "Link your Claude organization".